**Usage & Cost Admin API: request format**

The Usage & Cost Admin API is called with HTTP GET requests under the base URL `https://api.anthropic.com/v1/organizations`. Each request carries three headers: `anthropic-version: 2023-06-01`, `x-api-key` set to the Admin API key, and `Content-Type: application/json`. Options travel as query parameters. In Python with the `requests` library, where `api_key`, `endpoint` and `params` hold the key, the endpoint path and the options:

```python
base_url = "https://api.anthropic.com/v1/organizations"
headers = {
    "anthropic-version": "2023-06-01",
    "x-api-key": api_key,
    "Content-Type": "application/json",
}
url = f"{base_url}/{endpoint}"
response = requests.get(url, headers=headers, params=params, timeout=30)
```